**Q: I'm on a feature branch and gave my Claude Code subagent its own worktree. I expected it to start from my current commit, but my changes aren't there. Why?**

With `isolation: worktree` in the frontmatter, the subagent runs in a temporary git worktree. By default that worktree branches from your repository's default branch, not from the parent session's `HEAD`, so commits that exist only on your feature branch aren't part of its starting point.

```yaml
---
name: repo-auditor
description: Audits a large repository and reports what it finds
isolation: worktree
---
```

If the subagent leaves the worktree unchanged, Claude Code can remove it. The subagent's Bash and PowerShell commands also fail with an error if their working directory resolves to your main checkout.